**Scoped invocation policy for the Bedrock IAM role**

The scoped invocation policy is attached to the IAM role that Claude Code GitHub Actions uses when it runs through Amazon Bedrock. It grants four Bedrock actions:

- `bedrock:InvokeModel`
- `bedrock:InvokeModelWithResponseStream`
- `bedrock:ListInferenceProfiles`
- `bedrock:GetInferenceProfile`

In addition to these, the policy includes two `aws-marketplace` subscription actions. The role that carries it is the one trusted as a web identity by the GitHub OpenID Connect (OIDC) identity provider in the AWS account.